Access to organization webhooks, the Claude API beta that sends events about your organization to a URL, must be turned on for the organization, or requests return a `404`. Three cases are checked in order, and the first that fits applies. An organization with HIPAA readiness enabled can't use organization webhooks. Otherwise, an organization that can use customer-managed encryption keys has them. Every other organization, including one that has only customer-owned storage, requests access from its Anthropic account team.